# How to Set and Check the Service Tier in the Claude Python SDK

The Claude Messages API lets you limit which service tiers a request may use, and it reports which tier handled the request. Service tiers are legacy, and Priority Tier, whose requests are prioritized over all others, needs an existing capacity commitment.

**Step 1: Pick a value for `service_tier`.** The parameter accepts two values. `"auto"`, the default, uses Priority Tier capacity when it is available and falls back to your other capacity when it is not. `"standard_only"` uses nothing but standard tier capacity, which helps when you want to leave Priority Tier capacity unspent.

**Step 2: Send the request.** This Python example calls Claude Opus 4.8:

```python
import anthropic

client = anthropic.Anthropic()

message = client.messages.create(
    model="claude-opus-4-8",
    max_tokens=1024,
    messages=[{"role": "user", "content": "Hello, Claude!"}],
    service_tier="auto",
)
print(message.usage.service_tier)
```

**Step 3: Read the result.** The response's `usage` object carries a `service_tier` field next to the token counts:

```json
{
  "usage": {
    "input_tokens": 410,
    "cache_creation_input_tokens": 0,
    "cache_read_input_tokens": 0,
    "output_tokens": 585,
    "service_tier": "priority"
  }
}
```

The request parameter states what is allowed, and the response field states what was assigned. Sending `"auto"` does not guarantee `"priority"`. Anthropic assigns Priority Tier when your organization has enough Priority Tier capacity in input tokens per minute and in output tokens per minute. Otherwise the request proceeds at standard tier.